Ireland's Higher Education Authority, through the National Forum for the Enhancement of Teaching and Learning, gave partial support to a course now on Claude Academy. Its license is CC BY-NC-SA 4.0, and its 2025 copyright is held by Rick Dakan, Joseph Feller, and Anthropic. That course is AI Fluency for students.